To authenticate against the placeholder Example API, the sample MCP (Model Context Protocol) server in Anthropic's mcp-builder skill (TypeScript SDK v2 guide) attaches a bearer token to each upstream `fetch`:

```typescript
headers: { Authorization: `Bearer ${API_KEY}`, Accept: "application/json" },
```

A missing key is caught before any tool runs. At startup the program checks the value, and if it is absent it logs "EXAMPLE_API_KEY environment variable is required" via `console.error` and calls `process.exit(1)`. The value of `API_KEY` comes from the environment variable `EXAMPLE_API_KEY`.